**`CLAUDE_CODE_IDE_HOST_OVERRIDE`**

`CLAUDE_CODE_IDE_HOST_OVERRIDE` is an environment variable that overrides the host address Claude Code uses to connect to the IDE extension. Its value is the address you want used. When the variable is unset, Claude Code auto-detects the correct address on its own, and that detection includes routing from WSL (Windows Subsystem for Linux) to Windows.